Two requests land on a security architect's desk at an energy company that uses Claude Enterprise. The operations team wants Claude events cleaned up and sent to its data lake. The asset team wants to compare who has Claude access with its other records.

Each request matches an integration built on the Claude Compliance API. Beacon Security's Claude connector ingests Claude Enterprise activity and compliance data, normalizes and enriches it, and makes it available to security agents, SIEMs (security information and event management systems), data lakes and compliance archives. Axonius brings Claude Enterprise into the Axonius Asset Cloud, reconciling directory and access artifacts against other assets and exposures to surface coverage gaps, drift and identity risk.

She asks the Primary Owner, the only role able to do it, to enable the Compliance API in Organization settings > API, has an access key created, and connects the platform.